**Q: I set `DISABLE_AUTOUPDATER=1`, so my command-sourced plugin shouldn't be re-running its command each session. Is this a bug?**

That behavior is expected. For a plugin whose marketplace entry uses a `command` source, Claude Code re-runs the command once per session in the background, and that run doesn't depend on `DISABLE_AUTOUPDATER` or on the marketplace's auto-update setting. The variable that stops it is `CLAUDE_CODE_DISABLE_NONESSENTIAL_TRAFFIC`. With it set, Claude Code skips both background runs: the per-session one, and the one at startup or on `/reload-plugins` when the installed version is missing from the plugin cache. Explicit installs and updates of the plugin still run the command even with that variable set.